**Told to use tools, but no call in sight**

A warehouse inventory agent gets a response with `stop_reason` set to `tool_use`, searches that response for calls, finds none, and stalls. The turn had paused twice before this point. The agent uses Resumable Messages, the Claude API beta feature (header `resumption-2026-10-08`) in which one turn can span several responses.

The bug lies in looking only at the final response, which might hold no `tool_use` block. The calls can sit in earlier responses of the same turn. When `stop_reason` is `tool_use`, the agent gathers client tool calls from every response of the turn and runs them, apart from skipped calls.

It then sends a new `user` message with one `tool_result` for each call that it ran. That request keeps `resumption` enabled and omits the token:

```json
"resumption": { "type": "enabled" }
```